Claude Tag, which puts Claude in a team's channels and threads, is meant to be worked with as you would work with a colleague. The recommended habit has three parts. Ask it where you would ask a person. Give it real jobs to finish, meaning the kind you would otherwise do yourself or hand to a teammate. Correct it while it works.